Revocation notices at a shipping-software vendor used to read "Claude lost access to billing-service." Lately some say only "Claude lost access to" followed by nothing, and the developer suspects a bug in her template.

The template reads repository names from `github_access_changes` in the Claude Tag `ccr_agent_proxy_profile_updated` Activity Feed event. The Claude Tag API is beta and for Claude Enterprise organizations only. In two cases, repositories removed from a Bundle appear by ID alone:

- The change was made through the API and the organization stores data outside the US.
- The organization uses a customer-managed encryption key, might use one, or couldn't be checked for one.

Her notices should build on the ID field `repo_ids_removed` rather than `repos_removed`, and fall back to showing the GitHub ID or looking up the name in her own records when no name arrives.